Where a request starts decides which credential a Claude Platform app needs for billing its customers. When every customer-billed call to Claude is sent by servers in your own back end, with no agent sandbox or similar code that you don't fully control, you can skip per-customer OAuth credentials altogether. Under Linked billing, a beta feature of Claude Platform OAuth, such an app bills customers as its operator service account.